Printing just the text of a Claude Sonnet 5.6 reply requires filtering content blocks by type, because a response can begin with a `thinking` block. The Python code below does that and also reports why generation stopped, through `response.stop_reason`. Its request carries no sampling parameters, prefill, or forced tool choice, and sets `medium` effort through the Messages API method `client.messages.create`.

```python
client = anthropic.Anthropic()

response = client.messages.create(
    model="claude-sonnet-5-6",
    max_tokens=4096,
    messages=[
        {
            "role": "user",
            "content": "Analyze the trade-offs between microservices and monolithic architectures",
        }
    ],
    output_config={"effort": "medium"},
)

print(f"Stop reason: {response.stop_reason}")
for block in response.content:
    if block.type == "text":
        print(block.text)
```